# Agents first, sessions second

Claude Managed Agents is a beta feature of Claude Platform. Its endpoints need the header `anthropic-beta: managed-agents-2026-04-01`, which the SDKs add automatically for agent and session calls. Work with it begins with the CreateAgent operation. An agent is the stored configuration object, and `model`, `system`, `tools`, `mcp_servers` and `skills` are all top-level fields on it. In Python and TypeScript the method is `client.beta.agents.create`; in Go it is `client.Beta.Agents.New`.

Only two fields of the CreateAgent body are mandatory. The `name` is a string of 1 to 256 characters, and `model` selects the Claude model. A `description` of up to 2048 characters and a `system` prompt of up to 100,000 characters are optional.

```json
{
  "name": "Code reviewer",
  "model": "claude-opus-5-6",
  "description": "Reviews changes to the auth module.",
  "system": "You review code and explain each finding."
}
```

The `model` value above is a bare string. The field also takes an object of the form `{id, speed?, effort?, inference_geo?}`, in which `id` names the model and the other three keys are optional. The object is the form to choose when one of those settings is needed.

With an agent in place, a session puts it to work. The CreateSession body has two required fields of its own, `agent` and `environment_id`:

```json
{
  "agent": "agent_abc123",
  "environment_id": "env_abc123"
}
```

Passing the agent's ID as a plain string is shorthand for its latest version. A caller who wants a particular version sends an object, such as `{"type": "agent", "id": "agent_abc123", "version": 4}`.